**Q: I'm new to managing our Anthropic organization as code. Is there a way to pull a list of our RBAC groups into Terraform?**

Yes. The Anthropic Terraform provider, installed from the source address `anthropics/anthropic`, includes a data source named `anthropic_beta_rbac_groups`. RBAC stands for role-based access control. The data source returns RBAC Groups in `items`, a read-only attribute whose type is an attributes list, so you read values from it and do not set them.

```hcl
data "anthropic_beta_rbac_groups" "all" {}
```

The provider is in public beta, and Anthropic warns that continued development may bring breaking changes that require updates to your configuration. `anthropics/anthropic` is the only official source address for the provider.